An engineering director learns that developers across six teams have each written their own rules about what Claude Code may do on their machines. The results differ from laptop to laptop, and reviewing every developer's file by hand has become a monthly chore.

`allowManagedPermissionRulesOnly` is the Claude Code setting for this. It limits which permission rules from developers' settings apply.

Where the key goes matters. Its scope is `Managed`, the settings that an organization deploys, and that is the only place it can go. The user file `~/.claude/settings.json`, the project file `.claude/settings.json` and the local file `.claude/settings.local.json` are not valid homes for it. The director asks the administrators who deploy the company's managed settings to add the key there.